Luis leads a two-person agency and is uneasy about Claude launching many tasks in parallel on a client's site before he has seen the quality of one. His workaround is to feed it a single task and hold back the rest.

Claude Code's Projects offers a better way to start slowly. In a project (public beta on Pro, Max, Ultra, Team, and Enterprise plans), Claude runs each task in its own thread. For a new project, the recommended approach is to ask Claude to propose threads before starting them and to run only a few at a time. Luis might write in the project conversation, "Propose threads before you start them, and run just a few at once." These limits are meant to be temporary: once a few threads come back the way he wants, he drops them.